A trust and safety lead at an online marketplace has been shown an automated review system and wants proof that its decisions match what her human reviewers would have chosen. She asks an engineer how the example project checks its own accuracy.

The project is "Content policy enforcement with Claude", a cookbook in `capabilities/content_moderation` of the anthropics/claude-cookbooks GitHub repository. Content moderation means checking content against a written policy and then publishing it, rejecting it or sending it to a human reviewer. The cookbook includes an evaluation that runs the full moderation pipeline on labeled samples, meaning examples that already carry the expected label. It covers all three of the cookbook's domains, each with its own file:

```
data/<domain>/samples.jsonl
```

For every sample, the evaluation compares the pipeline's decision to the expected label. To see what was tested, she can open each domain's `samples.jsonl`.